A marketing coordinator returned from the December holidays and clicked a link to a mock-up that a colleague had sent. He was used to such links opening in a window of their own, which he kept on his second monitor. This time no second window appeared, and he asked whether his installation was broken.

Nothing was broken. Claude Desktop v20.3155.1 (2026-12-24) removed the separate Claude Design window. From that release, links to Claude Design opened the Design page in Claude's main window, or in the browser. The coordinator had to look for his colleague's work in one of those two places. The change also applied to v20.3155.0, published earlier the same day, and to the update v20.3155.2 (2026-12-28).